**Any rule of thumb for when to use underscores in Managed Agents PHP calls? I second-guess every vault and repo parameter.**

Check whether the name is a method argument or an array key. In the Anthropic PHP SDK's beta vault and repository calls for Claude Managed Agents, named method arguments are camelCase: `vaultID`, `vaultIDs`, `sessionID`, `displayName`, `authorizationToken`. Keys inside the plain `auth` and `resources` arrays are snake_case: `mcp_server_url`, `refresh_token`, `mount_path`, `authorization_token`. A credential rotation shows both styles, with `vaultID:` as an argument and `'refresh_token'` as a key:

```php
$client->beta->vaults->credentials->update(
    $credential->id,
    vaultID: $vault->id,
    auth: [
        'type' => 'mcp_oauth',
        'access_token' => 'xoxp-new-...',
        'expires_at' => '2026-05-15T00:00:00Z',
        'refresh' => ['refresh_token' => 'xoxe-1-new-...'],
    ],
);
```

A repository token takes both forms: `'authorization_token'` in a `resources` entry, and `authorizationToken:` in `$client->beta->sessions->resources->update`.